When the playbook-monitor agent in Anthropic's Commercial Counsel plugin suggests updates to a legal team's contract playbook, an attorney needs a way to approve or reject those pending suggestions and have the approved ones applied to the team's practice profile. That job belongs to the `review-proposals` skill, found in the `commercial-legal` plugin inside the GitHub repository anthropics/claude-for-legal.